Effort `high` is what Claude Code sends in place of a higher effort level in one specific case: thinking is turned off, the session runs on the Anthropic API, and the model is one Claude Code knows won't accept a higher level with thinking disabled. Opus 5 is one such model. The levels above `high` are `xhigh` and `max`.